**The Linked status on a user profile**

**Linked** is the status to look for at platform.claude.com/customers/user-profiles after Claude Platform OAuth linked billing (beta) returns `user_profile_already_linked` with a description starting `This organization already has an active connection`. Another profile of the same customer with that status may hold the connection. Confirm with the customer that the linked organization is theirs, because Anthropic doesn't display it. Two options follow: bill through that profile, or unlink it and send the customer to approve again with the profile that was refused.